A garden center owner, Sofia, has a stack of new customer sign-ups and wants to record extra details about each person, such as whether they grow vegetables or flowers. She wonders whether Claude can manage both the people and those details.

The Bird plugin in the Claude marketplace lists tools for both. For the contacts themselves, it includes `contacts_create` and `contacts_batch`. For contact properties, it includes `contact_properties_create`, `contact_properties_get`, `contact_properties_list`, `contact_properties_update`, `contact_properties_archive` and `contact_properties_unarchive`. The final pair are counterparts, one for archiving a property and one for unarchiving it.

Sofia connects Bird to Claude, signs in with Bird and makes her requests in conversation. According to Bird, whatever her account can do Claude can do through the plugin, and her client shows the current tool list, which grows as Bird does.